The per-request `headers` option of the Anthropic TypeScript SDK can replace the `anthropic-version` header, though you don't have to set that header at all. The SDK adds it automatically, using the API version that belongs to the SDK's major version. Supplying your own value, as below, might lead to incorrect types and other unexpected or undefined behavior in the SDK.

```typescript
const message = await client.messages.create(
  {
    max_tokens: 1024,
    messages: [{ role: "user", content: "Hello, Claude" }],
    model: "claude-opus-5-6"
  },
  { headers: { "anthropic-version": "My-Custom-Value" } }
);
```